**Confirming a run picked up again after a budget increase**

After a workflow run pauses at the budget of a Claude Managed Agents (beta) session and then resumes, the client receives the same event that marked the run's first real work. A workflow run here means one execution of a multi-agent program the agent wrote. Resuming after an interrupt is less dependable, as no event might be sent. The first occurrence can also lag behind `workflow_run.created`, or follow `workflow_run.status_idle` if the run began paused. The event to watch is `workflow_run.status_running`.